A Model Context Protocol (MCP) server on version 2026-07-28 may find, while handling a request, that it needs more input before it can finish. The result it sends in that case MUST include `inputRequests`, `requestState`, or both; a result that has neither field breaks the rule. `inputRequests` lists server-initiated requests that the client has to fulfill, and `requestState` is a string. The schema calls this result `InputRequiredResult`.